A request to an HTTP, SSE, or claude.ai connector MCP server in Claude Code can time out at 60 seconds even though the default tool-execution timeout is about 28 hours. The cause is a per-request timer that stdio and WebSocket servers don't have. To extend it, set a millisecond value greater than 60000 either in that server's `timeout` field in `.mcp.json` or in the `MCP_TOOL_TIMEOUT` environment variable. Choosing a smaller number can't reduce the per-request limit below 60 seconds; it only cuts the overall execution timeout.